Python code that attaches the beta header `files-api-2025-04-14` to its file uploads dates from the period when Claude's Files API was in beta. That period is over, and such code can be migrated away from the header. First confirm that the installed Anthropic Python SDK is at least 0.124.0, since the header-free form depends on it. File operations then go through `client.files`, with no beta header sent.